The antitrust terms of SEP-2133, the Model Context Protocol (MCP) extensions proposal created 2025-01-21, list what extension developers acknowledge. They may compete with other participants, they have no obligation to implement any extension, they are free to develop competing extensions and protocols, and they may license their technology to third parties, including for competing solutions. Status as an official extension does not create an exclusive relationship. Extension repository maintainers act in an individual capacity, using their best technical judgment.